A machine shop regularly receives photos of metal brackets from customers who have no drawings. Someone on staff remodels each part by hand, and the owner asks her developer whether an app could turn a photo into a 3D model file.

An "Image to CAD" application built as a workflow with Claude addresses this kind of need. The user drags and drops an image of a metal part onto a web page, and the app creates a STEP file, an industry standard format for 3D models. A workflow is a series of calls to Claude that follows predetermined steps. In this one, Claude describes the object in the image, then models it with the CadQuery library. A rendering of the model is created, and Claude grades it against the original image, with fixes and repeats if there are issues.